An index or a guide: that is the choice for anyone picking Claude Platform material intended for an AI model to ingest. If an index of the documentation, optimized for large language models (LLMs), is wanted, the item is llms.txt at https://platform.claude.com/llms.txt. If a concise API guide for Claude to take in is wanted, the item is the API primer for Claude ingestion at https://platform.claude.com/docs/en/claude_api_primer. Together, this pair is listed as "Resources for AI ingestion".